# Design note: using `compartment_id` in CMEK provisioning

Automation that creates Claude API Workspaces and protects them with a customer-managed encryption key (CMEK) has to treat `compartment_id` differently depending on the cloud and platform. The value identifies a Workspace's encryption compartment. It arrives in the Workspace object returned by `POST /v1/organizations/workspaces`, alongside `type` (always `"workspace"`), `id`, `name`, `created_at`, `archived_at`, `data_residency`, `display_color`, `external_key_id`, `tags` and `user_profile_id`.

**AWS KMS keys.** When the key isn't bound to a user profile, the KMS key-policy condition should reference `compartment_id`, which scopes the key to that compartment.

**GCP and Azure keys.** Anthropic enforces the compartment binding automatically on these clouds. The key configuration does not need to mention the value.

**The validation value.** For organizations that are not on Claude Platform on AWS, the required key configuration also includes a separate value used during key validation, distinct from `compartment_id`. The CMEK integration guide describes the full configuration.

**Claude Platform on AWS.** No separate validation value exists here. The organization's own key is validated against the Workspace's own `compartment_id` when it is attached through `external_key_id`. Ordering therefore matters: where the key policy uses the compartment condition, the automation must read `compartment_id`, add it to the policy, and only then attach the key. Since validation happens during attachment, a faulty key policy produces an error on the attaching request, and the automation should check that response.